A budget controller is asked to approve the most capable model for every workload and suspects that many jobs would be fine on something cheaper. She needs a rule for dividing the work.

Rakuten's method, described in Anthropic's July 2026 article, offers one. "As a large enterprise, we want to balance intelligence and cost," said Yusuke Kaji, General Manager of AI for Business, who was direct that cost decides how widely he can deploy. His team measured task completion ratio alongside cost per task. It then sent Claude Fable 5 the work where the extra capability changed the outcome and let smaller models keep the rest.

Although frontier capability comes at a frontier price, Kaji said two things made the math favor Fable 5: it got more done with fewer tokens and fewer wrong turns, and it needed less hand-holding.